**Scripting MCP Inspector launches, and I need a token I know in advance. Can I fix it, or just turn auth off?**

Both are possible, but pinning is what suits a script. Set the `MCP_INSPECTOR_API_TOKEN` environment variable and the MCP Inspector web backend uses that known value as its session token:

```bash
MCP_INSPECTOR_API_TOKEN=my-known-token npx @modelcontextprotocol/inspector
```

Setting `DANGEROUSLY_OMIT_AUTH=true` switches the token check off entirely. Do that only on a machine where nothing else can reach the Inspector's port. The token exists because the backend's Node server can spawn processes on your machine, and with the check disabled its `/api/*` routes lose that guard.